The allowlist pattern for Claude Tag, the feature that runs Claude in Slack, confines Claude to channels that an organization has approved. It has two halves: Claude is turned on in each approved channel and made off by default everywhere else. The pattern is needed because any member can invite Claude to a public channel. Order matters, since switching the default off also turns Claude off in channels that are in use, so the approved channels are enabled first. The Claude Tag API that handles the channel side is in beta and available to Claude Enterprise organizations only.